Device research for a trial protocol sometimes calls for a device identifier, a quality system requirement or a general device regulation. Anthropic's Clinical Trial Protocol skill, in the anthropics/healthcare repository, gives Claude a resource for each case. General device regulations are found in 21 CFR 800-1299, and quality system requirements in 21 CFR 820, labeled QSR. Identifiers are looked up at https://accessgudid.nlm.nih.gov/, the address the skill gives for GUDID.